To keep a record in Salesforce of when an agent helped a customer fill in a form over Zoom co-browsing, a developer can update the customer's lead with four custom fields: `Form_Assistance_Date__c`, `Assistance_Duration__c`, `Form_Completed__c` and `Agent_Id__c`. The date comes from `new Date()`, and the other three values come from a `sessionData` object. The partner-built Zoom plugin in anthropics/knowledge-work-plugins shows this pattern in its Form Completion Assistant use case, wrapped in a function named `logFormAssistance`.

```javascript
async function logFormAssistance(leadId, sessionData) {
  await salesforce.leads.update(leadId, {
    Form_Assistance_Date__c: new Date(),
    Assistance_Duration__c: sessionData.duration,
    Form_Completed__c: sessionData.completed,
    Agent_Id__c: sessionData.agentId
  });
}
```